Abdul curates his company's Claude Code plugin marketplace, the catalog defined in `.claude-plugin/marketplace.json`. Validation from the marketplace folder passed, yet a colleague later found a broken command file in one of the listed plugins.

A marketplace run has a limited reach. From a marketplace directory, `claude plugin validate` doesn't open the skill, agent, or command files of plugins that the marketplace lists in other directories. It also doesn't open the MCP server files that those plugins bundle.

To find errors in those files, Abdul validates each plugin directory separately, in addition to the marketplace:

```bash
claude plugin validate .
claude plugin validate plugins/formatter
```

He adds one such line to his CI job for every plugin directory in the catalog, and each run exits `1` when validation fails.